Fatima, an event planner, clicks an artifact link from her Claude data export while signed out on a shared office computer, and her seating-chart tool doesn't open. She'd like a copy that doesn't depend on a link at all.

Artifact links in a Claude data export open only for someone signed in with an active Claude account that has access to that artifact. A link also fails when the artifact is no longer available.

Fatima signs in with her own account and opens the seating chart. To keep a copy, she exports or downloads it from there, if that option is available for the artifact. She should check the result, because a download or export may not include the artifact's saved data.